**A diff full of spacing changes, and a retry that still fails**

A text diff between a refused Claude request and its retry may show reordered keys and different indentation. Neither affects fallback credit, the Claude Platform beta that credits caching when a refusal is retried on another model. Set those lines aside and check whether a field or a message actually changed. Bodies are only half of the comparison, since the betas on the two requests can also differ. For that reason, the logs should capture both bodies and both `anthropic-beta` headers.